**Seeing the newest personal marketplaces first**

To review which plugin marketplaces members of a Claude Enterprise organization created most recently, no sorting is needed, because the Plugins API returns marketplaces with the latest `created_at` at the top. An unfiltered request covers personal and organization marketplaces together. Passing `user` keeps only the personal ones and passing `organization` keeps only the organization's, both through the `owner_type` filter of `GET /v1/organizations/plugin_marketplaces`. A `source` filter is also offered, and a page can hold between 1 and 1,000 items as set by `limit`.